The Browser Automation Demo with Claude lives in the `browser-use-demo` directory of Anthropic's `claude-quickstarts` repository on GitHub. It is a reference implementation for building browser automation with Claude, and it drives the browser with Playwright. The demo ships a containerized Streamlit interface that shows how to let Claude navigate websites, interact with DOM elements (the structural elements of a web page), extract content and fill forms. Its README states that the project is meant for learning and development only and is not for production use.